**Grader and web tool settings in outcome-driven sessions**

The grader in a Claude Managed Agents (beta) outcome-driven session runs with neither `web_search` nor `web_fetch`. That holds for every web configuration on the agent toolset. A generous `allowed_domains` list, a short `blocked_domains` list, or no domain restriction at all leaves the grader in the same position, and `max_content_tokens` and `user_location` make no difference to it either.